**If `attestation` is `null` on a Compliance API security posture control, can I report that nobody has attested to it?**

No. The response displays only certain kinds of attestation and returns `null` for the rest. On a manual control, it shows those valued Completed or Accepted risk. On an automatic control, every attestation it shows is an accepted risk. A Failed attestation, a Completed one on an automatic control, and any attestation on an information-only control all leave the field `null`.

A `null` therefore means only that the response has nothing to show, which may or may not be because no one attested. To look for the hidden kinds, use the Compliance API's Activity Feed, which also records the attestations that the security posture response omits.